**Having Claude click and type in your desktop apps**

If a job has to be done inside an app on your machine, Claude can click, type, and move around your screen to do it. This feature is called computer use, and it requires Claude Desktop to be open throughout. Availability depends on plan: it is offered to Pro, Max, and Ultra users, while for Team and Enterprise it is a beta limited to some organizations and needs an Owner to enable it. Claude's default confirmation before permanently deleting files in connected folders does not extend to it.